**Upgrading the release first, moving later**

Suppose you plan two changes to a self-hosted Claude Managed Agents install on Google Kubernetes Engine: a new release, and a switch of the sandboxes from Agent Sandbox `v1alpha1` to `v1beta1`. One ordering is to complete the release upgrade, decide that the new release is staying, and only then start the API move. This ordering applies when the cluster's GKE version is lower than 1.36.3-gke.1767000.